A developer's first Claude Code session can enforce the organization's allow, ask and deny rules from the moment it opens while ignoring the administrator's `model` value and possibly starting in a mode different from `permissions.defaultMode`. That mix is expected when no settings were cached, the developer signed in at startup, the fetch from Anthropic completed in time, and nothing required security approval. It describes a timely first-launch delivery of server-managed settings.